For a digest that a job scheduler triggers, with the merchant agent running headless, the anthropics/commerce-agents repository provides a run built on its Messages API runtime. The merchant agent is the one that a business's staff use for back-office work. The code for this scheduled run is kept in the `merchant-agent/managed-agents` directory, in the folder named `scheduled-digest/`.